Gonzalo processes imaging results by sitting at a chat window and typing one instruction after another. When he leaves for the microscope room, progress stops until he returns.

The "Learn to work agentically" section of AI Fluency for Scientists (beta), a Claude Academy course, deals with exactly this limit. In a chat the user directs every step, so the AI saves time only while that person is there. The section shows how to hand over a whole workflow and how to know whether the result can be trusted.

Gonzalo would finish the section with two things. One is a tested skill that does part of his work the way he would do it. The other is an agent that reports on his field every week.